Between `claims.sub` and `subject_prefix`, an Anthropic federation rule for Google identity tokens should always use `claims.sub`. Federation rules are the part of Workload Identity Federation (WIF) that govern which tokens earn Claude API access. `claims.sub` holds the Google service account's complete numeric unique ID and matches it exactly, while `subject_prefix` should never be set for Google tokens.

```json
"match": {
  "audience": "https://api.anthropic.com",
  "claims": {
    "sub": "104892101234567890123",
    "email": "inference-worker@my-project.iam.gserviceaccount.com"
  }
}
```